"Thanks, that helps" should not cost a dozen model conversations. Gareth, who builds an engineering assistant for a public library's catalog system, wants maximum thoroughness on real investigations but fears that a session-wide switch would send helpers after every pleasantry.

Orchestration mode, shown in Anthropic's Python example for the Claude API, distinguishes the two cases. The mode is a session-level switch announced through a mid-conversation system message, which is available only on supported models and platforms. While it is on, `claude-opus-5-6` is expected to call the Workflow tool, which fans subtasks out to parallel subagents, for substantive requests without being asked. Trivial or conversational messages are answered solo, because the mode reminder instructs the model to treat them that way.

So "audit the overdue-fines logic" should fan out, and Gareth's thank-you should get a direct reply. Fan-out multiplies token usage, so the mode belongs on work that justifies the cost.